**I assumed Anthropic spins up a hosted browser when I turn on Claude's browser use tool. Where do I see that session?**

There is no such session, because Anthropic hosts no browser for this tool. With the browser use tool (`browser_toolset_20260801`) in the Claude API, nothing runs on Anthropic's side. Claude returns tool calls such as `navigate` or `read_page`, and your application carries out every one of them against its own browser automation. The component that does this is called the executor: the part of your application that drives the browser and produces the tool results. If Claude asks for `navigate` followed by `read_page`, your executor runs them in that order, and your application sends the results back in its next Messages API request.